**Q: `output_config` in a Claude Message Batch: does it go on `batches.create()` or somewhere else? Python SDK.**

Put it inside each request's params. A Message Batch is a list of Messages API requests that are processed asynchronously, and every `Request` in that list has its own `MessageCreateParamsNonStreaming` object. `output_config={"effort": "low"}` sits there as a sibling of `model`, `max_tokens` and `messages`, which makes effort a per-request setting:

```python
request = Request(
    custom_id="ticket-0",
    params=MessageCreateParamsNonStreaming(
        model="claude-haiku-5-5",
        max_tokens=1024,
        output_config={"effort": "low"},
        messages=[{"role": "user", "content": "Classify as positive/negative/neutral (one word): Fast delivery!"}]
    )
)
batch = client.messages.batches.create(requests=[request])
```

The `create()` call above receives only the `requests` list. To use low effort across the whole batch, include that line in every request you build.